The `hooks` setting in Claude Code is an object whose keys are hook events, such as `PreToolUse`. Each event maps to an array of groups shaped as `{ "matcher", "hooks" }`. Every entry in a group's inner `hooks` array has a `type`, which is one of `"command"`, `"prompt"`, `"agent"`, `"http"`, or `"mcp_tool"`.

```json
{
  "hooks": {
    "PreToolUse": [
      {
        "matcher": "Bash",
        "hooks": [
          { "type": "command", "command": "~/.claude/hooks/check-bash.sh" }
        ]
      }
    ]
  }
}
```